# How to list the routines Claude Tag runs in a Slack channel

Routines are the standing work that Claude Tag, Claude in Slack, carries out in a channel: scheduled jobs, watched channels, and similar ongoing tasks. The `!scheduled` command lists them.

**For the channel you are in,** send:

```text
@Claude !scheduled
```

Claude answers in the thread with the routines set up in that channel and no others. The command used to be called `!routines`, and `@Claude !routines` still gives the same result.

**For a different channel,** follow the command with a channel mention or the channel's ID:

```text
@Claude !scheduled #other-channel
```

Two conditions apply. You must be a member of the channel you name, and it must belong to your organization. The list comes back in a reply that only you can see, which keeps the other channel's routines from being posted for everyone in the channel where you asked.

**If the result isn't a list,** check what you typed after the command. A single word that is neither a channel mention nor an ID makes Claude explain how the command is used. Two or more words, as in `@Claude !scheduled for this week`, mean the message is no longer a command at all. Claude handles it as an ordinary prompt and begins a normal turn.

The command isn't among those that work in a Slack Connect channel, one shared with another company. Commands can also be enabled for some workspaces and not others, so send `@Claude !help` to see what yours supports.